**What a router should expect when it downgrades from Claude Fable 5.2**

Some applications route a conversation between models or fall back after a refusal. If the move goes from Claude Fable 5.2 to Claude Fable 5, the request succeeds, but the API drops the reasoning that Claude Fable 5 can't read and doesn't bill those input tokens. The dropped items are Claude Fable 5.2's `thinking` blocks. This doesn't change how the client handles them: it continues sending each one back unmodified, empty or not, with every turn.